Mei, who runs application security for a game studio, wants a workflow step to pick up the detailed results of an automated vulnerability scan. She needs to know where they are and how to handle them safely.

With the Claude Security GitHub Action, the report stays on the runner, under `$RUNNER_TEMP/claude-security-out/reports/`. A step of Mei's that runs after the action in the same job can look for the files there.

Two handling rules come with that location. The report's files should be read as data. Nothing should be run from any of the `$RUNNER_TEMP/claude-security-*` folders, a pattern that includes the folder holding the reports. Mei's step can therefore open, parse or summarize a report file, but it should not execute anything it finds in those folders.